A software engineer at an agency opens Claude Desktop to continue a coding task and is stopped by **This version of Claude Desktop is too old for the Code tab**. Ordinary conversations in the same app still work, which makes the message puzzling.

The message concerns the agent helper, the component of Claude Desktop that contains Claude Code and that the app downloads from `downloads.claude.ai`. The helper on his machine is older than Claude for Government accepts in Code. That happens when the app is out of date, or when the app hasn't downloaded its new helper. Chat and Cowork aren't affected, which explains why his conversations still run.

The fix has three steps, in this order:

1. Update Claude Desktop.
2. Allow `downloads.claude.ai` on the network.
3. Restart the app.